**Q: Max workspaces on a telemetry destination's list, Claude API?**

The limit is 1,000. A telemetry destination's workspace list, which you grow one entry at a time with the beta endpoint `POST /v1/organizations/telemetry_destinations/{destination_id}/workspaces/{workspace_id}`, can contain no more than 1,000 workspaces. The cap is on the list itself. On an `include` list, the entries are workspaces whose spans go to the destination, and on an `exclude` list, they are workspaces whose spans are kept from it. A destination with `workspaces.type` set to `all` doesn't have a list at all. Re-adding a workspace that is already listed changes nothing, so repeating a call doesn't consume another slot.